Dana runs sales operations at a freight company, and her team keeps switching between a chat with Claude and their Salesforce tabs. She wants them to reach customer records from inside the conversation, but a rep should not gain a way around the permissions already set in Salesforce.

The Claude marketplace on claude.com lists a Salesforce plugin, also called Salesforce Headless 360, marked Beta. It uses the Salesforce MCP Server. According to the listing, the server lets teams securely access Customer 360 data and Salesforce capabilities without leaving the chat, "all while honoring Salesforce security, permissions, and governance." That wording addresses both of Dana's concerns, although it is the listing's own claim about a Beta product. The listing page has an "Add to Claude" link, which opens in a new tab.